Moving mainframe COBOL to containerized microservices while keeping the business logic intact is a task that Anthropic suggests a legacy-to-cloud agent might take on. The agent might understand the organization's existing COBOL patterns and convert them systematically, updating the architecture as it goes. Anthropic uses this case to illustrate agents built for one particular technology transition, a category its guide "Scaling agentic coding across your organization" (insights as of August 2025) names migration and modernization specialists.